**160.79.104.0/23 sits inside 160.79.104.0/21**

`160.79.104.0/23` is one of Anthropic's inbound ranges, which your network connects to for the Claude API, Claude Console, and claude.ai. It forms part of `160.79.104.0/21`, an outbound range from which Anthropic connects to your systems. The overlap is intended. Firewall rules remain specific to direction, however: a rule written for one direction doesn't cover the other.